An archive named `download.tar` has arrived for the infrastructure engineer at a restaurant-reservation startup, soon after Anthropic approved the company to keep its restaurants' retained Claude prompts and responses in its own storage. The engineer needs to know what it is and where it goes.

It is the Terraform module for the buckets used by Enterprise Frontier Safeguards (EFS), in beta (Preview) on Claude models on Google Cloud (Google managed). The Anthropic account team sends the module once an organization is approved as an EFS platform, meaning a company that offers EFS to its own customers. Unpack it into a new `module` folder:

```bash
mkdir module && tar -xf download.tar -C module
```

Then check the files in the way that `module/cms-setup/README.md` describes. The `main.tf` that defines the buckets is later saved next to this folder.